The first-party Claude API and the cloud platform APIs are the two ways to reach Claude. The first-party API suits new integrations, full feature access, and a direct relationship with Anthropic; it offers direct access to the latest models along with Anthropic billing and support. Cloud platform APIs run through AWS, Google Cloud, or Microsoft Azure and integrate with the provider's billing and IAM (identity and access management). They suit existing cloud commitments, specific compliance requirements, and consolidated cloud billing, but feature availability varies from platform to platform.